The founder of a spreadsheet-cleanup tool opens the per-customer Claude usage export and finds a line with no customer on it. She suspects a bug that loses track of who made the requests.

The line is normal output of the Usage and Cost Analytics API. Her customers are user profiles under Linked billing in Claude Platform OAuth, a Beta Service, and the export groups results by `user_profile_id`. A row whose `user_profile_id` is null holds two kinds of usage. One is usage that named no profile. The other is usage that's metered outside requests, such as code execution container time.

Her report should therefore accept a null ID and show that row under its own label, for example "unattributed", without assigning it to a customer. Its presence alone doesn't prove that requests lost their profile, since container time from code execution lands in the same row.